Secure customization and fine-tuning of Claude models through Amazon Bedrock was a planned offering that Anthropic had recently shared, as it noted in its September 28, 2023 announcement. Amazon Bedrock is the fully managed service giving Amazon Web Services (AWS) customers access to foundation models. Anthropic said the technique optimizes Claude's performance with AWS customers' expert knowledge and proprietary data to drive more relevant results, while limiting the potential for harmful outputs.